**Handover notes for the next maintainer of our Claude Platform OAuth service**

*Status of the dependency.* Claude Platform OAuth is prerelease software, a Beta Service. Anthropic provides it under our agreement, such as the Commercial Terms of Service, plus the Service Specific Terms. Expect that behavior, parameters and even endpoints can change while the beta lasts, and remember that it might not be suitable for production use.

*Touching the keys.* We authenticate with a client assertion, a JWT from our identity provider, which is verified with our JWKS, the provider's set of keys. Before changing that set, confirm three things. Each signing key has a `kid`, since a single key without one disables the whole set. The `kid` in the assertion's header points to a key that is in the set. Where that key declares an `alg`, the provider signs with that very algorithm.

*Switching to a secret.* As a confidential client, we could authenticate with a client secret. The change is confined to the request body: remove `client_assertion_type` and `client_assertion`, and add `client_secret`. Check how the HTTP library transmits it. A secret in the URL query string gets rejected by `auth.claude.com`. A secret in an HTTP Basic `Authorization` header is never read, and the header's presence can lead the pushed authorization request (PAR) endpoint to refuse the call.

*Adding sign-in.* Today we only create billing connections. Sign-in requests have an additional reference, "Sign-in scopes, tokens, and claims". Read it together with the general OAuth endpoints and parameters reference, and treat it as the deciding one when they conflict.